**Q: How long should the token that authorizes the Zoom Meeting SDK stay valid in a React Native app? Can I generate one and keep reusing it?**

Long-term reuse goes against the guidance in the Zoom plugin, the partner-built Claude plugin in Anthropic's knowledge-work-plugins GitHub repository. The token in question is the Meeting SDK JWT, which the React Native wrapper receives as `jwtToken` in `initSDK` and uses for SDK authorization. The plugin's rule for it reads: "Keep JWT short-lived and rotate aggressively." That means giving the JWT a brief lifetime and replacing it often. The same security model adds that tokens are generated server-side only and that the SDK secret is never shipped in the app.